# How to set a Claude Tag spend limit for a pilot

The spend limit is the monthly cap on how much of your organization's usage balance Claude Tag, Claude in Slack, can consume.

**1. Check what your plan requires.**

- On a **Team** plan, this setup has to be done before anything runs. The plan has no usage balance until you fund it, and Claude stays silent in channels until then. Buy credits at `claude.ai/admin-settings/usage` first, then set the limit.
- On an **invoiced Enterprise** plan, the limit is recommended but optional. Without one, usage goes on your invoice with no ceiling, so set one to cap your exposure during the pilot.

**2. Open the usage page** at `claude.ai/admin-settings/usage/claude-tag`.

**3. Enter an amount** in your organization's billing currency. One limit covers every paired workspace, and it resets at the start of each month.

**4. Pick a first number without a price-per-task estimate.** No per-task cost guidance is published for Claude Tag. Choose an amount you're comfortable spending in the first month.

**5. Watch and adjust.** The same page breaks usage down by channel, and you can change the limit at any time once you have seen real figures.

One case hides the numbers you need. When a promotional credit covers the pilot's usage, the per-channel breakdown reads $0.00. Go to `claude.ai/analytics/claude-tag` instead, find the **Spend by channel** table, and follow its **List price** column.